**Q: Porting our Claude cache-hit logging to Go and Java. What are `cache_read_input_tokens` and its sibling called there?**

The two prompt caching usage fields keep their meaning and change their casing by SDK language:

| API field | Java, PHP | C#, Go |
| --- | --- | --- |
| `cache_creation_input_tokens` | `cacheCreationInputTokens` | `CacheCreationInputTokens` |
| `cache_read_input_tokens` | `cacheReadInputTokens` | `CacheReadInputTokens` |

So Go starts the name with a capital letter, as C# does, while Java starts it in lowercase, as PHP does. The creation field counts tokens written to the cache when a new entry is made, and the read field counts tokens retrieved from the cache for that request. When both are 0, the Claude API didn't cache the prompt.